**Limits of IAM actions as a control over the Claude Console (Claude Platform on AWS)**

Writing IAM policies for Claude Platform on AWS does not put every Claude Console screen under IAM action checks. Those checks apply to traffic passing through the AWS gateway, and some Console requests go straight to Anthropic instead. Whenever a page, or one part of it, skips the gateway, it skips the checks too. The pages that behave this way include **Spend limits**, **Logs**, **Cost**, and **Usage**, along with the **HIPAA compliance** card.